**Avoiding flattering load-test numbers from a caching MCP server**

Sending the same argument thousands of times lets a server that caches results, or that dedupes identical requests, appear much faster than real traffic would show. Changing the arguments from call to call addresses this. The MCP Inspector's load testing offers two mechanisms, usable in the same run: placeholders, which are filled in per call, and `--load-args-file`, which supplies argument objects from a file.

```bash
# placeholder
mcp-inspector --cli <server> --method tools/call --tool-name lookup \
  --tool-arg id=user-{{seq}} --load --load-requests 1000

# args file
mcp-inspector --cli <server> --method tools/call --tool-name search \
  --load --load-args-file args.ndjson --load-duration 30
```